PopHIVE, a Claude plugin providing harmonized US public health surveillance data from the Yale School of Public Health, does its calculations on the server. Its Claude marketplace listing says that every level, trend, rank and correlation is computed server-side. The listing adds that each result comes with full provenance, caveats and a deep link to the matching chart on pophive.org.